**Q: Zoom `report:read:admin`: does it go beyond meetings and webinars? I'm guessing usage, logs and billing reports are in there too.**

Your guess is correct. The Zoom plugin's classic OAuth scopes reference (in the `oauth` skill, anthropics/knowledge-work-plugins) associates `report:read:admin` with ten further APIs. For usage and activity, it lists Get daily usage report, Get active or inactive host reports, Get sign In / sign out activity report and Get operation logs report. For particular services, it lists Get telephone reports, Get cloud recording usage report and Get remote support report. It also includes Get upcoming events reports, and two billing APIs: Get billing reports and Get billing invoice reports.